Deciding which part of Anthropic's Compliance API to call starts with what is needed. Events about administration and resources, across the whole organization, come from the Activity Feed. The material itself, meaning chats, files, projects, project attachments, and transcripts of local or remote sessions, is available for Claude Enterprise data and nothing else. The group of endpoints that carries this Enterprise-only limit is known as the content endpoints.